**Q: I added sandbox entries to `.claude/settings.local.json`, and Claude Code acts as if they aren't there. I thought whatever I put in the local file always takes effect?**

That assumption doesn't always hold. `.claude/settings.local.json` is a valid place for Claude Code's Bash sandbox settings, and what you put there applies to that one project. Claude Code can ignore entries in this file, though. Two cases involve managed settings:

- Managed settings set `allowManagedDomainsOnly` to `true`.
- Managed settings set `allowUnsandboxedCommands` to `false`.

These are examples rather than a complete list. If your project-level sandbox entries seem to have no effect, check whether managed settings apply to your Claude Code setup and whether they set either key to those values.